`auto`, the Claude Managed Agents (beta) permission policy under which the server allows, denies or pauses each tool call, is meant to be paired with other safeguards. Four are recommended:

- limited networking
- a key with narrow permissions
- a budget
- an alert on idle sessions

The last one matters because a call that `auto` pauses waits for approval, and a paused session waits indefinitely.